The Dext connector for Claude is read-only in every one of its tools, according to its marketplace listing. It reads from two places: Dext, the bookkeeping automation platform, and the firm's connected accounting software. The listing states that it does not create, edit or delete records, that it does not post journals, and that it does not file returns.